**CrowdSec skill for Claude: safety confirmations**

The CrowdSec skill for Claude enforces safety confirmations before destructive operations, according to its listing in the Claude marketplace. The listing gives two examples of such operations: purging all decisions and mutating firewall state. This behavior belongs to an operational skill that installs, configures, manages and debugs the CrowdSec Security Engine directly from the user's terminal.